`Optional<ErrorType>` is the return type of `errorType()` on `AnthropicServiceException` in the Claude Java SDK. The method supports programmatic classification of Claude API errors, with values such as `RATE_LIMIT_ERROR` and `OVERLOADED_ERROR`. Because the value is wrapped in an `Optional`, code unwraps it before use, for instance with `.ifPresent(...)`.

```java
try {
    client.messages().create(params);
} catch (AnthropicServiceException e) {
    e.errorType().ifPresent(type ->
        System.out.println("Error type: " + type)
    );
}
```

The exception class lives in `com.anthropic.errors`.